Because a platform can revise its terms whenever it likes, any copy of them in a client brief risks becoming outdated. Disclaimers, terms and disclosures from platforms are therefore left out in every form, including quotation, paraphrase and summary, and so are the disclosure pages in statements or exports supplied by the advisor. Composing new disclaimer language or reusing it from an earlier brief is also forbidden. These limits apply to Claude under Step 5 of alts-brief, a skill in Anthropic's Claude for Financial Advisors plugin.